**Jentic Against Two Alternatives: The Listing's Own Comparisons**

Jentic's page in the Claude marketplace (claude.com/marketplace/plugins/jentic) sets the plugin against two other things: searching for an API by hand, and other connectors, the add-ons that link Claude to outside services. Both comparisons are Jentic's claims about itself.

| Point of comparison | As Jentic's listing describes the alternative | As Jentic's listing describes Jentic |
|---|---|---|
| Finding an API by hand | A dozen tabs, a few directories, and an afternoon reading docs | One question |
| Other connectors | Each adds a single integration | Adds the ability to find thousands |

The first comparison concerns effort. According to the listing, the typical search for a suitable API is spread over browser tabs, directories and documentation, and takes up an afternoon. Jentic says it collapses this into a single question put to Claude.

The second comparison concerns scope. An integration is a link to one particular service. The listing puts the contrast in two sentences: "Every other connector adds a single integration. This one adds the ability to find thousands." What Jentic claims to add is therefore a way of finding APIs.

The figure behind "thousands" is stated on the same page. Jentic searches more than 10,000 APIs from inside Claude, and its tagline is "Search 10,000+ APIs and get the one you need."